Tool runner support on five platforms covers the Messages API, in beta, for all Claude models. The five are Amazon Bedrock, Amazon Bedrock (bedrock-runtime), Claude Models on Google Cloud (Anthropic managed), Claude Models on Google Cloud (Google managed) and Microsoft Foundry. The tool runner is the part of Anthropic's SDKs that runs tools when Claude calls them and handles the agentic loop. Its Managed Agents support is listed for none of these five; that listing exists only for the Claude API and Claude Platform on AWS.